The Yardi Deal Manager plugin for Claude, which connects commercial leasing data from Yardi Deal Manager to Claude, is built for four groups: leasing teams, brokers, asset managers and property owners. Its marketplace listing describes these intended users as people who need timely, reliable insights to make confident decisions.